**`stop_details.recommended_model: null`**

A `null` in `stop_details.recommended_model` goes with five situations in which server-side fallback, the Claude API beta for retrying refusals on another model, hands back the previous model's refusal with no retry:

- The fallback model is blocked by a workspace rate limit of 0.
- The category of the refusal is excluded.
- Default routing offers no model for that category.
- A tool-use block is open in a stream.
- A compaction summary was declined.

A fallback model that is rate limited or overloaded is a different case, and there the field names the model.